A beekeeping journal app runs its hive-advice chat on Claude Fable 5.1, and its serializer writes keys in camel case. When the developer fed saved requests to the preserved-thinking migration probe, a script that replays captures to measure lost reasoning, the output said that it had removed `prefixMismatchBehavior` from `block_binding`.

That message is the probe working as designed. `block_binding` is the beta object, sent under `anthropic-beta: thinking-binding-controls-2026-08-01`, that controls the Claude API's check on replayed `thinking` blocks. The field inside it is `prefix_mismatch_behavior`, with the value `"error"` or `"drop_block"`. The probe deletes any other key it finds there and names the one it deleted.

The app's own request builder still emits the wrong name and needs correcting to the exact spelling:

```json
"thinking": {"type": "adaptive", "block_binding": {"prefix_mismatch_behavior": "drop_block"}}
```